To view mapped query cells on a UMAP plot, the scArches workflow in the scvi-tools skill of Anthropic's bio-research plugin runs three scanpy (`sc`) calls: `sc.pp.neighbors` with `use_rep="X_scVI"`, then `sc.tl.umap`, then `sc.pl.umap`. They rely on the embedding saved in `obsm["X_scVI"]`, which places query cells in the latent space shared with the reference. That embedding is produced, once the query model has been fine-tuned, by `query_model.get_latent_representation()`.

```python
import scanpy as sc

adata_query.obsm["X_scVI"] = query_model.get_latent_representation()
sc.pp.neighbors(adata_query, use_rep="X_scVI")
sc.tl.umap(adata_query)
sc.pl.umap(adata_query, color=['cell_type', 'batch'])
```